**Finding streamed text in a Claude API event**

Streamed text from the Claude API is not located at the top level of the event that carries it. The `text` value, along with its `type`, lives within a field named `delta`, and a second required field, `index`, accompanies it. This layout describes the `content_block_delta` event for text, as given in a reference answer from the July 2, 2024 Claude Cookbook guide "Retrieval augmented generation". In that guide's recorded evaluation, an answer naming `type` and `text` as the required fields was graded incorrect.